The figures block is a table that `computed-figures.md` in Anthropic's Claude for Manufacturing plugin requires from every skill run that reports a number. Code produces it, and it appears before the prose that uses it, with one row per figure. Its four columns are shown here with two of the file's sample rows:

| Figure | Value | Computed from | Filter or query |
|---|---|---|---|
| Maintenance records, HAAS-VF4-02 | 9 | maintenance export | `asset_id == "HAAS-VF4-02"` |
| Measured ÷ upper control limit | 1.87 | inspection export | measured and limit both from the same computation |